A data engineer keeps adding services behind his team's Claude Tag gateway and would like the agent to find out what is available by asking. He also wants a harmless call that shows whether a caller is recognized at all.

The anthropics/claude-tag-wif-gateway-sample gateway has a route for each need. The discovery route lets the agent learn at runtime what the gateway offers:

```
GET /list-services
```

The repository's README calls this one useful pattern for making a gateway discoverable to the model.

The readiness probe lives at the root and answers either method:

```
GET /
POST /
```

It only confirms that the caller's token is valid and maps to a principal, an identity in the operator's system. Both routes are defined in `gateway/main.py`.